# The token exchange in Enterprise Managed Auth

Enterprise Managed Auth is the feature of Claude Team and Enterprise plans that connects an organization's users to an MCP connector automatically. In place of an interactive consent flow, Claude holds an identity assertion, a signed JSON Web Token about the user, and exchanges it at the connector's authorization server for an access token.

The exchange begins with a form-encoded `POST` to the token endpoint. Claude does not follow redirects on this request, so the advertised endpoint must answer directly. With client authentication omitted, the request looks like this:

```http
POST /token HTTP/1.1
Host: auth.example.com
Content-Type: application/x-www-form-urlencoded

grant_type=urn:ietf:params:oauth:grant-type:jwt-bearer
&assertion=eyJhbGciOi...
&client_id=your-registered-client-id
&scope=read%20write
&resource=https://mcp.example.com
```

The `client_id` field identifies the client under which Claude is registered. When registration is through a Client ID Metadata Document, the value is that document's URL. A client that has a secret or key should be made to prove it on this request. For a client secret, the server accepts the `client_secret_post` method, since Claude places the secret in the request body.

The authorization server then validates the assertion, finds the matching user, and replies with a standard OAuth token response. That response includes `expires_in` and, for this grant, contains no refresh token. The interactive OAuth flow is different: it depends on refresh tokens, and the server should continue to issue them there.

A refresh token is unnecessary in this grant because renewal is automatic. Once the access token expires, Claude exchanges a fresh assertion, and the user does nothing. A short lifetime, one hour for example, therefore works.